While freeing disk space, a sysadmin named Owen notices old version folders under `~/.claude/plugins/cache/` for plugins he updated last week. He starts drafting a cron job to delete them.

Claude Code already cleans these up. When Owen updates or uninstalls a plugin, Claude Code writes an `.orphaned_at` marker into the previous version directory. A background cleanup removes the directory once that marker is at least 14 days old, so last week's folders are simply too young. The cleanup skips a version that it sees a session on the same machine still using.

One condition can leave folders behind for longer. The sweep runs only while `installed_plugins.json`, the record of installs, lists at least one install. If Owen uninstalls his last plugin, the orphaned directories stay until he installs another one.